Availability of dynamic workflows in Claude Managed Agents covers every team: the feature is on for all of them. Dynamic workflows are the mechanism through which an agent runs many agents in phases as a background workflow run. An individual agent is still set up for the feature in its own configuration, where `multiagent` carries the type `multiagent_20261001` and `workflows: {type: "enabled"}`, along with a system-prompt line about when a run should start.